**Where do hand-written examples rank when building an eval set for a Claude app, and how many should I write?**

They rank third, behind production transcripts or logs and behind bug reports or support tickets. Five to ten examples off the top of your head is the amount to aim for. Their weakness is a skew: people tend to recall what is salient to them, which usually differs from what users send most frequently. For that reason those examples serve as a seed and shouldn't be the whole set. They remain useful even if you end up synthesizing inputs, because synthesis should start from three to five real examples of this kind.